**"Your receipt from Anthropic" emails**

"Your receipt from Anthropic" is the subject line to search for when looking for emailed Claude invoices. For Claude Pro, Max, and Ultra plans purchased on the web, every invoice is sent automatically to the billing email address on the subscription. Searching that inbox for the subject line brings up invoices that were emailed earlier. The same invoices can also be opened in Claude, in the Invoices section of Settings > Billing.